Last quarter, Hannah lost a customer whose status tile had been green all year. She leads a customer success team and now keeps a private list of accounts that worry her despite good numbers. She wonders whether an agent could learn to look past the charts.

That problem is the central idea of the Account Intelligence Agent, a breakout exercise in Anthropic's `anthropics/agent-sdk-workshop` repository. The exercise builds a pre-renewal briefing agent around one observation: accounts that look healthy on the dashboard can still be in trouble, and good account intelligence surfaces those signals. One mock account, A-2201 (Pelledryn Data Sciences), is designed to look great on paper while hiding a warning in its interaction notes. Hannah can run `./workshop breakout account-intelligence`, ask for a briefing on A-2201, and see whether the agent finds the warning or only repeats the healthy numbers.